`ClaudeLanguageModel`, not `LanguageModelSession`, is where `serverTools` is set in Claude for Foundation Models (beta, Swift, OS 27 betas). The reason is that the session type belongs to Apple. Server tools are web search, web fetch and code execution on Anthropic's infrastructure. Conversations that need different sets of them use separate model instances:

```swift
let searchModel = ClaudeLanguageModel(name: .sonnet5, auth: auth, serverTools: [.webSearch(maxUses: 5)])
let codeModel = ClaudeLanguageModel(name: .sonnet5, auth: auth, serverTools: [.codeExecution])
```